**Questions and answers: switching a Claude agent from read-only mode to edit mode**

*My application knows the moment a user unlocks edit mode. Is tool search the feature for that?*

No. Tool search handles discovery: Claude locates the tools it needs in a large library by itself. A mode switch is a decision your application makes, and the Claude API feature for it is mid-conversation tool changes (beta). The same feature fits a resource that became available or a capability you want to revoke.

*How do I announce the change?*

Append a system-role message containing a `tool_addition` or `tool_removal` block. A tool added by reference must already be in `tools[]`, with `"defer_loading": True` if it starts hidden. In Python, for a declared tool named `update_record`:

```python
{"role": "system", "content": [
    {"type": "tool_addition", "tool": {"type": "tool_reference", "name": "update_record"}},
]}
```

A removal must sit immediately before an assistant message, or last in `messages`.

*Which beta header do I send?*

Send `inline-tools-2026-09-15` or `mid-conversation-tool-changes-2026-07-01`. Only the second is offered on Bedrock Mantle and Vertex. An older sample with another header and other block shapes comes from an earlier preview, and both of those are deprecated. Claude Opus 5.6 and Claude Sonnet 5.6 are among the supported models, and Claude Sonnet 5 is not.

*Where do the SDK types for these blocks live?*

The Claude SDKs type `tool_addition` and `tool_removal` on `client.beta.messages`.

*Edit mode also needs browser use. Can I define that tool inline?*

Not during the `inline-tools-2026-09-15` beta. That header lets a `tool_addition` carry a full `tool_definition` for other tools, but browser use and computer use must be declared in `tools` and then added with a `tool_reference`.